**Q: Is there a way to make a little tool inside Claude and pass it along to other people?**

Yes, custom artifacts are the feature for that. They let you build tools in Claude and share them.

To learn how, use the Claude Academy tutorial titled "Build and share tools in Claude with custom artifacts." It is 9 minutes long. If you'd like to see artifacts in the wider context of everyday work first, Claude 101 on Claude Academy also teaches them, along with projects, skills, and connected tools.